**Q: How should a CAIS citation look in output from the Claude for Financial Advisors plugin, and can I trim it in a document?**

Anthropic's plugin tells Claude that a field filled from a sentence or row carrying a bracketed number in an answer from CAISey, CAIS's assistant, gets that citation after its value, with every page it lists:

```
[CAIS citation cite_0f3a9b27: Harbor Point Credit Fund - Offering Package.pdf, page 12]
```

This form is used wherever the citation is carried, and a value from a sentence with no number carries none. A document may shorten the file name, but it never drops CAIS's name, the citation id or the page, because they tell a reader which system to check the value against, and where.